Having no default retention period does not make a cloud session transcript permanent. Remote session transcripts in the Compliance API carry no such period, yet one group vanishes after any of three actions: a Slack workspace is disconnected, a channel is removed, or the channel is deleted in Slack. From then on the API can't retrieve them. These are Claude Tag session transcripts, and an integration required to keep them should archive each one as it is ingested.